**How Resumable Messages completes a turn**

Once Resumable Messages (Claude API, beta) resumes a paused turn, the interrupted block comes back whole: it has both the output written before the pause and the new output. A `stop_reason` of `end_turn` signals that the turn is finished. The assistant turn is then the complete blocks of every response combined, for example a `thinking` block from the first response and a `text` block from the second.